**A waiting call doesn't lock its goal**

A pending confirmation in Claude Managed Agents holds back one tool call, not the outcome that call was meant to produce. With async tools (beta, header `managed-agents-2026-04-01`), the agent calls tools from scripts and keeps working during the wait. It can therefore accomplish the waiting call's goal some other way before you give an answer. Plan for that possibility whenever a call waits for your confirmation.